Sandboxed commands in Claude Code can be given a placeholder version of a credential file, called a sentinel copy, while the sandbox proxy puts the real value into outbound requests. That works on Linux and WSL2. A macOS user gets an unreadable file instead, since with filesystem isolation on the entry is handled as a read block ahead of any `extract` or `decode` step. The placeholder behavior is `"mode": "mask"`, and an outright block on reading the path in the sandbox is `"mode": "deny"`. Both are set per entry in `sandbox.credentials.files`.